**Q: For the Outlook version of the Claude Office add-in, I figured I'd take the Sonnet 4.5 model ID from the gateway test, change the name and keep the suffix. Will that do?**

Drop the suffix. The `claude-for-msft-365-install` setup wizard checks Outlook against Claude Opus 4.7 or Claude Sonnet 5 (or newer), and the IDs it gives for those two differ in shape from the Sonnet 4.5 examples.

With `gateway_api_format=bedrock`, use `us.anthropic.claude-opus-4-7` or `us.anthropic.claude-sonnet-5`, with no `-v1:0` suffix. The Sonnet 4.5 example is `us.anthropic.claude-sonnet-4-5-20250929-v1:0`.

With `gateway_api_format=vertex`, use `claude-opus-4-7` or `claude-sonnet-5`, with no `@` date. The Sonnet 4.5 example is `claude-sonnet-4-5@20250929`.